A developer tuning a Claude-powered invoice classifier reads every failed case in her eval, patches the prompt, and watches the score climb. She cannot tell whether the app improved or merely learned those particular invoices.

Hill-climbing, the loop of running a fixed eval, reading failures, changing the app and rerunning, handles this with a split. Cases are divided into a train set and a held-out test set. The analyzer, which reads transcripts and proposes changes, sees train transcripts only. Test transcripts stay unopened, and nothing from a test case's content informs a proposed change. The headline score comes from the test set, reported as the delta against the starting point.

That split is the only thing separating a real improvement from an overfit one. For the invoice classifier, she sets aside test invoices, studies only train failures, and treats train gains as supporting detail.